Working on a Linux desktop, a contributor has edited the part of the claude-agent-sdk-python download script that Windows users depend on, and none of his test runs ever enter that code.

They cannot, because the Windows path sits behind `platform.system() == "Windows"` and is unreachable on Linux. The repository's `verify` skill says to drive it with a small runner that forces the platform check:

```python
patch.object(m.platform, "system", return_value="Windows")
```

The runner is paired with a stub `powershell` that reads the `-Command` text and honours `$env:CLAUDE_CLI_INSTALL_SCRIPT`, so the real PowerShell installer is never run. The skill calls this "the one place where forcing the platform is legitimate", so he keeps the patch to this Windows path and does not apply it elsewhere in his checks.